While other glue code goes away in the single-agent-loop-kit support-desk example, `handoff_to_claims` and `ClaimsSession` remain, and one prompt is not edited. The audit of 2026-10-08 gave its reasons in PLAN.md: the prompt belongs to an outside insurer in the example, that insurer requires the customer's own conversation with its agent to serve as the claim record, and the agent talks with the user over multiple turns. The subagent concerned is claims, whose verdict is a high-confidence "keep".